Before handing Claude dozens of transcripts to mine for an agent's memory, run a few first and review the rebuilt store. Expand the batch once the curation looks good to you. The reason is price: more sessions and longer sessions raise the cost in roughly linear fashion. This advice covers dreams, the research preview feature of Claude Managed Agents. A small first dream in the Python SDK can use just two sessions:

```python
dream = client.beta.dreams.create(
    inputs=[
        {"type": "memory_store", "memory_store_id": store_id},
        {"type": "sessions", "session_ids": [session_a, session_b]},
    ],
    model="claude-opus-5-6",
    instructions="Focus on coding-style preferences; ignore one-off debugging notes.",
)
```